To speed up a code-review bot on the Claude API, a developer plans to pick the smallest Claude model that passes her eval and tune its other settings afterward. That order can discard the best option before it is tried.

Model, effort level and thinking setting form one search space. A larger model at lower effort can beat a smaller model at higher effort on both speed and quality. The reverse can happen too, so size alone doesn't decide it.

In a measured latency search she sweeps the three together. Each mix of model, effort and thinking is a configuration. She runs configurations over the same review tasks, interleaved, with her current setup always among them, and compares whole configurations on wait and quality.